**Chasing invoices is fine, but how do I know the money shows up in time for payday?**

The plan-payroll skill in Anthropic's Small Business plugin addresses this directly. After invoice-chase ranks the overdue invoices, the skill tells Claude to connect that ranking to the cash forecast from Step 1. Claude should show what is expected to be collected inside the horizon, the forecast window in days, and whether that amount actually closes the payroll gap. If it doesn't, Claude is supposed to say so. The skill's own illustration is that a reminder that pays in 45 days does nothing for a Friday run.